**Reading tools from the profile without changing them**

A game developer on Windows lets an AI agent run builds in a sandbox, using tools installed under her own account. She worries that the agent could now overwrite her installed Python or fill her `AppData` with cache files.

In the Windows alpha of the Anthropic Sandbox Runtime (srt), the profile read grant gives the sandbox group read and execute access to a list of directories in her user profile. It gives no write access at all. Sandboxed commands still write only where `filesystem.allowWrite` says, for example the working directory:

```json
{
  "filesystem": {
    "allowWrite": ["."]
  }
}
```

Caches do not land in her folders either. The sandboxed process keeps its own `USERPROFILE`, `HOME`, `APPDATA`, `LOCALAPPDATA`, `TEMP` and `TMP`, and tools write their caches under those locations.